**Git and token records for a self-hosted Agent Proxy**

Anthropic-managed git activity in claude.ai/code and Claude Tag sessions that use a self-hosted Agent Proxy can leave records with identifiers for fetches, pushes, and pull requests. Anthropic can keep similar records for credential sign-in failures and for tokens it issues for model calls. A fetch or push record can carry a hash of the repository name, while a pull request record includes the repository and branch names. The fetch, push, and pull request records don't follow the organization's data retention period.